Restoring access to the key management service is the fix when a Claude Platform workspace's customer-managed key (CMEK) lives in a service that can't be reached. The CMEK is the encryption key that you hold and attach to the workspace. Once it has stopped working, Anthropic can't decrypt anything it protects, and that lasts until the service can be reached again. Stored data isn't changed in the meantime.